`description` is a string field in a Claude Code plugin's `plugin.json` manifest that briefly explains the plugin's purpose and functionality. The recommended length is 50-200 characters. The plugin-dev plugin's manifest reference advises authors to focus on what the plugin does rather than how, write in active voice, mention key features or benefits, and keep the text under 200 characters for marketplace display.

```json
{
  "description": "Automates code review workflows with style checks and automated feedback"
}
```